**Browser UI for a Managed Agents session from the CLI?**

*I'd rather follow my Claude Managed Agents session in a browser than in a terminal. Can the ant CLI launch that, and is it view-only?*

Add `--web` to the connect command (ant CLI 1.32.0 or later):

```bash
ant beta:sessions connect sesn_011CZkZAtmR3yMPDzynEDxu7 --web
```

The CLI starts a local server on `127.0.0.1` that serves the Claude Console's session viewer, prints the URL, and opens it in your browser. The viewer is interactive: you can send messages, interrupt the agent, and allow or deny tool calls from the page.

If you don't want the browser launched for you, also pass `--no-browser`. The local server stays up until you press Ctrl+C.